**Code review question. A commit from September 2024 deleted `max-tokens-3-5-sonnet-2024-07-15` from our Claude client. Didn't that cap our Claude Sonnet 3.5 responses below 8,192 tokens?**

No, the deletion was safe by then. On August 19, 2024, outputs of 8,192 tokens on Claude Sonnet 3.5 came out of beta, and the Claude API no longer required the `max-tokens-3-5-sonnet-2024-07-15` header for them. A commit made in September 2024 came after that change, so it removed something that the longer output length no longer depended on.

The header mattered only for the window that began on July 15, 2024, when it was introduced as `anthropic-beta: max-tokens-3-5-sonnet-2024-07-15`, and ended with the August 19, 2024 release.